**Explanations of insurance coverage from our Claude support agent run to several paragraphs, and we can't cut them without losing detail. How do we keep people from giving up while they wait?**

Stream the answers. With streaming, the customer gets the response progressively and can begin the first paragraph while Claude is still generating the later ones, so nobody sits waiting for the entire reply to finish. The gain is in perceived response time, meaning how long the wait feels to the customer. For potentially lengthy responses like your coverage explanations, that can improve user engagement and satisfaction. You keep the full level of detail in each answer and change only how it is delivered, using the Anthropic Streaming API and a front end that shows text as it arrives.